**Scoping an evaluation for a Claude application**

An eval is a set of input examples, a way to run an application against each input, and a way to grade each output. Before any of those parts is built for a Claude-powered app, the eval needs a defined subject.

That subject is one flow. A single product can easily hold ten things worth measuring: a classifier in one place, a summarizer in another, an agent loop somewhere else. Each of them needs its own inputs and its own grading, so a grand unified benchmark across the whole app is the wrong target. The useful opening question is which feature needs a number first. In the claude-api skill, the `/claude-api build-eval` command can answer this question up front: an argument passed to it is read as the use-case or feature to measure, and it is confirmed with the developer instead of being asked for from scratch.

Once the flow is chosen, locate its entry point. This is the function, endpoint or script that accepts a user input and produces the output that matters. Reading it should reveal five things:

- the model being called
- the provider serving that model
- the system prompt
- the tools
- the form of the output, which may be text, JSON, a tool trajectory or a file

The provider matters because it constrains the runner, the script that executes the app over the cases. A Claude app may use the first-party Anthropic API, Claude Platform on AWS, Amazon Bedrock, Vertex AI or Foundry. Whichever one the app uses, all runner code has to use that provider's client class and model-ID format. The rule includes judge calls, meaning requests in which a model grades an output.